Captions for a stock-photo library come back from Claude through a Go worker, but the database column fills with struct dumps because the code formats the entire reply with `%+v`. Only the words should be stored.

A response in the Anthropic Go SDK holds a list of content blocks in `message.Content`, and blocks come in different variants. Calling `AsAny()` on a block yields the concrete variant, which a type assertion can pick out:

```go
for _, block := range message.Content {
	if textBlock, ok := block.AsAny().(anthropic.TextBlock); ok {
		fmt.Println(textBlock.Text)
	}
}
```

Should the worker later offer Claude tools, a type switch separates text from tool requests:

```go
for _, block := range message.Content {
	switch block := block.AsAny().(type) {
	case anthropic.TextBlock:
		println(block.Text)
	case anthropic.ToolUseBlock:
		println(block.Name)
	}
}
```

The caption to save is the `Text` field of each `anthropic.TextBlock`.